`Anthropic(middleware=...)` and `client.with_middleware(...)` both accept several middleware in the Anthropic Python SDK, but their syntax differs. Middleware means code that intercepts the SDK's requests and responses. The constructor parameter, used when the client is created, takes a list. The method, used for a single request, takes each middleware as a separate argument.

```python
# first and second are middleware functions
client = Anthropic(middleware=[first, second])   # list, at client creation
copy = other_client.with_middleware(first, second)  # separate arguments, one request
```

The value returned by `with_middleware()` is a copy of the client it was called on. It shares that client's HTTP client, which is why the copy must not be closed.